Showing customers what is changing in their business, and the reasons behind it, is the goal of personalized experiences that one financial company says it is building with partners like Anthropic. The approach joins frontier AI reasoning, Claude included, to the company's own proprietary data, capabilities, intelligence and human expertise. Intuit calls the result a "financial system of intelligence," a phrase it used in its statement for Anthropic's article on commerce agents.